# Troubleshooting: remote managed settings lines in Claude Desktop's Code tab

**Symptom.** After you send a message in the Code tab of Claude Desktop, a line about remote managed settings shows up in the conversation.

**Meaning.** Your session is eligible for server-managed settings, the settings your organization's administrator maintains on a server. `Remote managed settings failed to load` means Claude Code either could not fetch them or could not apply the server's response. Interactive Claude Code sessions show the same warning. In the Code tab, another line is added whenever the state of the fetch changes, so you may also see these:

- `Remote managed settings are still loading`: the session went ahead while the fetch was in progress.
- `Remote managed settings did not load`: the fetch finished with no answer.
- `Remote managed settings have now loaded`: the settings arrived after one of the warnings. The remainder of the line states whether a remote policy applies.

**Fix.** Read the cause given in parentheses and act on it.

1. For a network cause, confirm that this machine can reach `api.anthropic.com`.
2. For an authentication cause, run `/status` and check your sign-in.
3. For `no setting in the server response could be applied as written`, contact your administrator. The server did reply, but every setting it returned failed validation, so the correction has to be made on the server. Versions before v2.1.282 worded this cause as `server returned invalid settings`.

**More detail.** Either `/status` or `claude doctor` gives the full diagnostic.